Lucía leads an engineering group on an Enterprise plan and is preparing for three new hires. She runs `/team-onboarding` in Claude Code, expecting the option to share the result with her team, but the offer never appears. A colleague running the same command sees it.

The difference may be how each session is signed in. Claude Code 2.1.333 (November 30, 2026) changed `/team-onboarding` on Team and Enterprise plans to offer team sharing only in a session on the user's claude.ai login. A session that is not on that login does not get the offer. To share, Lucía opens a Claude Code session on her claude.ai login and runs `/team-onboarding` there.